**Q: I like to get ahead, so I figured I'd have Claude book the payroll journal entry as soon as the run is drafted, then submit it later. That's fine, right?**

No. The payroll-prep skill in Anthropic's small-business plugin is firm on this in its Books Sync reference: "Sync after the run is submitted, never before." The drafted, or proposed, run and the run that actually happened differ any time the owner edited a line at the last step. If the proposal gets posted and a line is then changed before submission, the books hold a journal entry that will not reconcile to the bank. Waiting until submission means the entry reflects the run that really went through.